**Untruncated transcripts and the limits they outgrow**

Untruncated transcripts mean an Inference hooks request body grows with the conversation. The model's context window keeps bodies under about 10 MB in practice, while the protocol permits up to 64 MiB. Defaults of 1 MB for nginx `client_max_body_size` and 100 kB for Express `express.json()` are far smaller. A rejected body counts as a webhook failure, so with **Allow the request** failure handling an oversized prompt would reach the model uninspected. Inference hooks are a Claude Enterprise feature only.